Announcements from the tooling team at a healthcare software vendor tend to get skimmed and filed as optional. The team's manager is preparing to launch Claude Code and wants engineers to treat this one as something that matters.

The Claude Code communications kit recommends lining up a C-suite sponsor, before sending, to send or co-sign the announcement. The sponsor can be the CTO, CIO or SVP Engineering. The kit includes an executive variant, in email and Slack/Teams formats, meant to go out under the executive's name and from their account. Launches sent by an executive consistently see higher open rates and faster first-week activation than the same message from an admin or tooling team, and they signal a company priority rather than an optional experiment. The manager drafts the variant, fills in [Exec Name] and [Title], and asks the CTO to send it.